Out of habit, Aisha launches Claude Code with the short model name `sonnet`. She is migrating a mobile app and wants one script to apply the same change in many files, but the session says `it only works with Opus 5.5, Sonnet 5.5 and later models`.

The message comes from Code Mode, the experimental feature in which Claude writes JavaScript that makes several tool calls in one step. Her short name is the likely cause, because aliases such as `sonnet` select older models on some providers.

She should pass the full name of a supported model that her account can use, and start a new session:

```bash
claude --model claude-opus-5-5
```

On Microsoft Foundry, the value to pass is the name of her deployment of a supported model.